**Q: We launched Claude Code last month and people installed it, but they barely use its features. Is there follow-up material I can post?**

Part 2 of the Claude Code communications kit is built for that stage. It is a tips and tricks campaign of twenty ready-to-paste Slack/Teams messages designed to drive feature activation after launch. Topics include choosing the right model, quick first tasks, the `/init` command that writes a `CLAUDE.md` project file, and referencing files with `@`.

Every message follows one four-part pattern: a hook, the payoff, a "try it now" prompt, and a docs link for going deeper. You copy the message body straight into Slack or Teams. The messages are draft copy, so rewrite them in your organization's voice and replace the [bracketed placeholders] first.